**Header and scope for a new MCP tunnel integration**

Platform engineer Gustavo is filling in an access request before he writes any code. His team is about to automate MCP tunnel management for the first time, and the form asks which endpoint the automation will call and what permission its credential needs.

For a new integration, the answer is `/v1/tunnels` on the Claude API. Requests include this beta header:

```
anthropic-beta: mcp-tunnels-2026-06-22
```

The credential is a WIF token, and the permission it must carry, called its scope, is `workspace:manage_tunnels`.

Gustavo may come across a similar-looking pair, the `mcp-tunnels-2026-05-19` header and the `org:manage_tunnels` scope. Those go with the Admin API's Get Tunnel Certificate endpoint under `/v1/organizations/tunnels`, which is deprecated, superseded by `/v1/tunnels`, and due for removal after a migration window. They let existing integrations keep working in the meantime, so they don't belong on his form.